**Q: I'm new here and just tried to list our Safety Cases. I got a 404, and a teammate got a 403 on the same call. Are those separate problems we need to debug differently?**

For listing Safety Cases through the Safety Cases API, the remedy is the same for both. A 401, a 403, or a 404 on the list request all send you back to your access setup. Take the steps for getting access to the Safety Cases API and compare your configuration against each one in turn, without skipping any. Your teammate should do the same. This advice is specific to the list request, since these three status codes have separate fixes when they come from a message read, meaning a request to read a flagged message.